Household portfolios appear in three tool names within one Claude connector: `clone_household_portfolio`, `create_household_portfolio`, and `list_household_portfolios`. The same connector lists `clone_portfolio`, `create_portfolio`, `get_portfolio`, and `list_portfolios`, and it has `get_model` and `list_models` as well. These nine portfolio and model tools are part of BlackRock Advisor Center, which serves financial advisors through the Claude marketplace on claude.com.